`"tool_references": []` is what the Claude API's tool search tool returns when a search completes without matching any tool. The array normally holds `tool_reference` objects that point to discovered tools, and it sits in a `tool_search_tool_search_result` object. Being empty doesn't change that type, and the API doesn't count a no-match search as an error.

```json
{
  "type": "tool_search_tool_search_result",
  "tool_references": []
}
```